**Q: We run Claude in Excel through Amazon Bedrock. I figured the Google Sheets version could point at Bedrock too, or at least Vertex AI since it's Google. Where do I configure that?**

There's nowhere to configure it in this beta. Claude for Google Workspace does not support third-party inference, meaning running Claude through Amazon Bedrock, Google Cloud Vertex AI, Azure AI Foundry, or an LLM gateway. Claude for Microsoft 365 supports those platforms, and the Google Workspace extension does not yet.

The extension requires signing in with a Claude account, including SSO if your organization uses it. API keys and cloud-provider sign-in are not supported in the Google extension.